**I prefer YAML. What does a JSON outputs request to Claude look like through `ant`?**

The `ant` CLI for Claude Platform accepts the whole request as a YAML heredoc after `ant messages create`. Include the model, `max_tokens`, the messages, and `output_config.format` with `type: json_schema` plus your `schema`:

```bash
ant messages create <<'YAML'
model: claude-opus-5-6
max_tokens: 1024
messages:
  - role: user
    content: >-
      Extract the key information from this email: John Smith
      (john@example.com) is interested in our Enterprise plan and wants
      to schedule a demo for next Tuesday at 2pm.
output_config:
  format:
    type: json_schema
    schema:
      type: object
      properties:
        name: {type: string}
        email: {type: string}
        plan_interest: {type: string}
        demo_requested: {type: boolean}
      required: [name, email, plan_interest, demo_requested]
      additionalProperties: false
YAML
```

The schema lists its `properties`, marks them `required` and sets `additionalProperties: false`. Although the request is YAML, the answer from `claude-opus-5-6` is JSON, delivered in the response's text content block.